A literature-review agent on Claude Fable 5.1 runs for hours, and the Claude API's threshold compaction has condensed its history along the way. Comparing two captured requests by hand, the developer spots differences in very early messages and starts hunting for a bug that loses reasoning.

The position of those messages decides whether they matter. Fable 5.1 has preserved thinking, which checks replayed `thinking` blocks against the conversation that produced them. For `messages`, that check begins again at the last threshold compaction block, and anything before the block is left out of the comparison.

The migration script `prefix_diff.py` applies the same rule to captured requests, and its output states when it compared from such a block. Client-side compaction is a separate case: an app that rewrites earlier turns with its own summary is making an edit.